A company whose product calls a Sonnet model should check the version before offering customers Enterprise Frontier Safeguards (EFS), under which safety data sits in a bucket held by the company or the customer. On the Claude API and on Claude Models on Google Cloud (Anthropic managed), the Messages API beta of EFS for customer traffic lists four versions from this family. They are Claude Sonnet 4.6, Claude Sonnet 5, Claude Sonnet 5.5 and Claude Sonnet 5.6.